Amara has just inherited an ngrok setup from a colleague who left, with no handover notes. She wants to survey what exists before changing anything, and asks which categories the ngrok plugin for Claude can enumerate.

The plugin's Claude marketplace listing shows twelve tools that begin with `gw_list_`:

```
gw_list_agents
gw_list_app_users
gw_list_certificate_authorities
gw_list_domains
gw_list_endpoints
gw_list_event_destinations
gw_list_event_subscriptions
gw_list_ip_policies
gw_list_ip_policy_rules
gw_list_kubernetes_operators
gw_list_secrets
gw_list_tcp_addresses
```

Read as a checklist, the names cover agents, app users, certificate authorities, domains, endpoints, event destinations, event subscriptions, IP policies, IP policy rules, Kubernetes operators, secrets and TCP addresses. Those twelve categories give Amara an outline for her survey of the inherited ngrok setup.